The review-reputation skill in Anthropic's Small Business plugin tells Claude to rank quiet customers, those overdue relative to their usual ordering interval, by past value and not by length of silence. Its reasoning is that the owner has time for fifteen conversations, not two hundred, and those fifteen should be the relationships that mattered. It lists value measures in order of usefulness: lifetime spend, then order frequency, then most recent order size. Claude is to use whatever the connected data actually supports and say which measure it used.